**Self-test: route each Enterprise Frontier Safeguards request**

Enterprise Frontier Safeguards (EFS) is in beta, and a company can't turn it on without Anthropic's approval. Name the correct route for each case, then compare with the answers.

1. A company calls Claude on Amazon Bedrock.
2. A company uses Claude Models on Google Cloud (Google managed) and has no Anthropic account team.
3. A company was asked by its software vendor to apply.
4. Outside users type their own prompts into a company's Claude-based product and get open-ended replies.
5. Outside users rely on a company's Claude-based product that doesn't let them prompt the model.
6. A company has a Business Associate Agreement (BAA) with Anthropic and Legacy Zero Data Retention (ZDR).

**Answers**

1. AWS provides the access.
2. The Anthropic sales team is the contact. A company that has an account team goes through that team.
3. The "Apply from a vendor's link" process replaces the standard application.
4. This product is a promptable offering. The company may still apply, and its internal use is covered, but the product isn't. Every customer has to apply for EFS or apply for Legacy ZDR, unless Anthropic lets the company check eligibility itself.
5. This product isn't a promptable offering, so the application covers it along with internal use. EFS is set up with a single user profile for the whole application.
6. EFS belongs in a new organization. The company shouldn't confirm that its current organization is free of protected health information (PHI), and that holds both in the Verification Portal, Anthropic's site for applying to programs, and through the account team.